**I figured `webinar:read:local_archiving_token` would be the plain scope for getting a Zoom webinar's archive token. Correct?**

Not according to the Zoom plugin's granular scopes reference in Anthropic's knowledge-work-plugins repository. For the endpoint "Get a webinar's archive token for local archiving", the only scope listed is the admin one, `webinar:read:local_archiving_token:admin`. The reference shows neither a base scope without a suffix nor a `:master` variant. That sets it apart from the local recording join token, which is listed with both a base scope, `webinar:read:local_recording_token`, and an `:admin` form.